Information about a file and the file's actual contents come from different requests in the Claude Platform Files API. Someone who needs the contents of a document produced in a Claude Managed Agents session sends `GET /v1/files/{id}/content`. In the TypeScript SDK that request is `client.beta.files.download(id)`, whose result is a `Response`. Someone who only wants the description of the file drops the `/content` segment and sends `GET /v1/files/{id}`, which returns metadata and is wrapped by the beta method `client.beta.files.retrieveMetadata(id)`.